Suppose a developer wants four things from Claude Code: `npm run` commands should go through with no prompt, `git push` should ask first, the `.env` file should not be read, and new sessions should open in `acceptEdits` mode. These map in order to `allow`, `ask`, `deny` and `defaultMode`, all inside the `permissions` object of `settings.json`:

```json
{"permissions": {"allow": ["Bash(npm run *)"], "ask": ["Bash(git push *)"], "deny": ["Read(./.env)"], "defaultMode": "acceptEdits"}}
```